Before agreeing to run someone else's sample server, a staff engineer wants to know how much code she would have to read and what its parts are. She has an afternoon for it.

The host server of the sentry-autofix quickstart, in anthropics/claude-quickstarts, is about 600 lines of TypeScript. The host is the program she runs herself, while the Claude Managed Agents sessions that fix Sentry errors run on Anthropic's side. It has four parts:

- a webhook route that receives Sentry's deliveries
- one `sessions.create` call per Sentry issue
- a loop that answers the agent's one custom tool, `open_pull_request`
- a Sentry OAuth login helper

The reading, reproducing and fixing happen in the session, so her review of the host covers those four pieces.